Before recommending an inventory service to her shop-owning clients, IT consultant Adaeze has a question. The service draws its own interface right inside a Claude chat, and she wants to know where that interface runs and what it can reach on the internet.

Such a service uses an interactive connector, a connector whose app Claude displays in the conversation. Claude applies two relevant limits to every one of these apps. The app runs in a sandboxed frame, and the connector has to declare in advance which external domains its app needs to contact.

These limits don't vouch for the app's content, which is the responsibility of the connector's developer. Adaeze should extend trust only as far as she trusts that developer, and she can check the connector's Verified, Community, or Custom label to see how closely Anthropic has reviewed it.